**Pre-flight checklist for cloud administrators supporting an EFS launch**

Use this list before your company offers Enterprise Frontier Safeguards (EFS) to its customers ("end customers") on Claude Models on Google Cloud (Google managed). EFS is in beta (Preview on Google Cloud) and writes retained prompts and responses to a Cloud Storage bucket.

**Organization controls**

- [ ] Find out whether you use domain-restricted sharing or VPC Service Controls. Either can block setup, so speak to your Anthropic account team before doing anything else. Your Google Cloud account team can assist as well.
- [ ] If a VPC Service Controls perimeter applies, allow the EFS service accounts in it. Take the names from `cms-setup/accounts.tf` in the Terraform module, or from the commands that link a project and give access to your key.

**Traffic separation**

- [ ] Give your own workloads, and end customers without EFS, projects apart from the EFS project. On the models that EFS covers, that project turns away requests that carry no active user profile, the per-customer record whose ID accompanies each request.

**Extra items when an end customer holds their own key and bucket**

- [ ] Plan to send their Messages API requests from somewhere other than the project where you saved your bucket. Your Anthropic account team sets up the sending projects.
- [ ] Confirm that each sending project has no EFS bucket set and that no other organization uses it for EFS. Missing this can make requests fail or keep the data from ever reaching the customer's bucket.
- [ ] Ask about the history of the project that will hold their buckets. One project holds EFS buckets for a single organization, and buckets you set on a profile count as yours. If any other organization, whether the customer's own or another platform's, had EFS buckets there in the last 33 days, the customer needs a separate project.